**My mental model is that Claude thinks once up front, makes a plan, and then fires off its tools without further reasoning. Is that the limit?**

It isn't. With thinking, a Claude agent that uses tools can reason between its tool calls, so reasoning isn't confined to the start of a task. Anthropic demonstrates this in the Claude Platform example "Build an agent that thinks across tool calls," which builds a small inventory agent that reasons between one call and the next. One caution for your implementation: when you combine adaptive thinking with tool calls on the Claude API, your application has to pass the thinking blocks back correctly.